# Pre-launch checklist: turning on fallback credit for a Claude deployment

Work through these items before shipping fallback credit, the Claude Platform beta in which a refused request is retried on another model using a credit token from the refusal.

**1. Confirm the model.** The supported list, by family:
- Fable: `claude-fable-5-2`, `claude-fable-5-1`, `claude-fable-5`
- Mythos: `claude-mythos-5-2`, `claude-mythos-5-1`
- Opus: `claude-opus-5-6`, `claude-opus-5-5`, `claude-opus-5`
- Sonnet: `claude-sonnet-5-6`, `claude-sonnet-5-5`

**2. Confirm the platform.** Availability is beta everywhere it is offered: Claude API, Claude Platform on AWS, Amazon Bedrock, Amazon Bedrock (bedrock-runtime), Claude Models on Google Cloud (Anthropic managed), Claude Models on Google Cloud (Google managed), and Microsoft Foundry.

**3. Note how the token is bound.** Amazon Bedrock and the Google managed version of Claude Models on Google Cloud have no workspaces. On those platforms the token is tied to the caller identity.

**4. Send the beta header.** Its value is `fallback-credit-2026-07-01`. Python SDK users call `client.beta.messages.create` with `betas=["fallback-credit-2026-07-01"]`.

**5. Handle a missing prefill flag.** The refusal's `stop_details` can include `fallback_has_prefill_claim`, which your code reads to decide whether to try continuing the partial response. Some cloud platforms can leave it out, and an absent flag should still lead to a continuation attempt. Compare these Python conditions, where `details = response.stop_details`:

```python
# Wrong: also skips the continuation when the flag is missing
if details.fallback_has_prefill_claim:
    ...

# Right: skips it only when the flag is false
if details.fallback_has_prefill_claim is not False:
    ...
```